**Hiding naming quibbles while keeping anything that breaks a test**

A team wants one review call in which Claude Sonnet 5 skips style and naming preferences yet reports every defect with real consequences. Asking for "important" issues is too qualitative for this purpose. The fix for single-pass self-filtering is a concrete threshold in the prompt, such as:

```text
report any bugs that could cause incorrect behavior, a test failure, or a misleading result; only omit nits like pure style or naming preferences.
```